On the launch checklist for a woodworking cut-list app, a co-founder has written "confirm Apple account can pay for AI calls." The iPad app reaches Claude through Apple's Foundation Models framework, so she assumed that Apple relays the traffic and collects the fee.

Neither is true of Claude for Foundation Models, the beta Swift package that the app uses. Each request goes from the app directly to the Claude API. Apple sits outside the request path and sees neither the prompts nor the responses.

The charge lands on the team's Anthropic account, at standard API pricing. The checklist item should therefore point to their Anthropic organization, which needs either an available credit balance or an active billing method to cover the app's usage.